A technical writer lists the memories in a store to read what an agent has saved, but every entry shows its text as `null`. She suspects that the memories are empty.

The more likely explanation is a default. The `anthropic_beta_bedrock_memories` data source in the Anthropic Terraform provider has a `view` argument that decides whether each memory includes its `content`. It accepts two values, `basic` and `full`. The default is `basic`, which sets `content` to `null`. Setting `full` includes the text.

```hcl
data "anthropic_beta_bedrock_memories" "readable" {
  memory_store_id = "memstore_..."
  view            = "full"
}
```

One condition comes with the change: under `full`, a page holds at most 20 items. Had she wanted only paths and sizes, `basic` would have been enough.